Search ads have brought steady bookings to Elena's language school for two years. Now a colleague wants to try sponsored articles, and Elena is unsure whether to spread her ad money evenly or stay with what she trusts.

The budget optimization principles in the `campaign-plan` skill, part of Anthropic's marketing plugin in anthropics/knowledge-work-plugins, give two figures. The first principle is to start with the highest-confidence channel and allocate 60-70% of the paid budget there. The second is to reserve 15-20% for testing new channels or tactics.

Following both lets Elena put most of the paid spend where she has the most confidence while leaving room to experiment. With a $10,000 paid budget, search ads would receive $6,000 to $7,000, and the sponsored content idea would be funded from the testing reserve.